**Late results: normally harmless to the cache**

A late result is how an application using async tools on the Claude Messages API delivers a call's output at a later point in the conversation. It is placed at the end of `messages`, so content already in the prompt cache usually remains unchanged. The response just before it can alter that outcome. If that response was empty, or if the developer left it out of the history, the late result can invalidate the cache from the previous result on.